# Reviewer's Checklist Before Signing Off a Reconciliation

Anthropic's finance plugin, found in the knowledge-work-plugins GitHub repository, includes a reconciliation skill for comparing general ledger balances with subledgers, bank statements or third-party data. The skill does not provide financial advice and states that qualified financial professionals should review all reconciliations before sign-off. A reviewer can turn several of its rules into checks.

- **Is the record complete?** Every reconciliation should show the preparer, the reviewer and the date, along with a clear explanation of all reconciling items, which are the differences between the two balances being compared.
- **Was the preparer independent of the account?** Under the segregation practice, whoever reconciles an account should not also be the person who processes its transactions.
- **Is any difference left unreconciled?** The skill's example escalation table, which is illustrative, applies to a difference of any amount and says "Cannot close — must resolve or document". A small leftover figure is treated the same way as a large one.
- **Was it finished on time?** The work should be done within the close calendar deadline, which the skill describes as typically T+3 to T+5 business days after period end.
- **Does it match the other accounts in form?** Standardization calls for templates and procedures that are consistent across all accounts.
- **Will it be kept properly?** The reconciliation and its supporting detail should be maintained as the organization's document retention policy requires.